**Short glossary: database terms in a self-hosted Claude Managed Agents upgrade**

**`PGHOST`.** A variable that can supply the database host. It is one of three accepted places, along with the connection string and that string's PostgreSQL service file. With no host in any of them, the upgraded server doesn't start, whichever release you came from.

**`channel_binding=require`.** A connection string parameter that may stay only when the login uses a SCRAM password. For a token login or any other method, delete it, or the server won't start after an upgrade from any release.

**Migration connection.** The connection that the database migration uses. In an upgrade from 0.17.0 or earlier, the migration or the server fails when the migration goes through a pooler in transaction mode. Give it a direct connection in `migrate.database.url` in the server values file on Kubernetes, or in `store.migrate_database_url` on Docker Compose.

**`store.control_database_url` and `store.listen_database_url`.** Additional connection settings that you may have set. When upgrading from 0.17.0 or earlier, each one that is set has to reach the same database as `store.database_url`. Strings that reach different databases make the migration or the server fail.

**Session mode.** The PgBouncer mode that lets you keep the pooler while leaving transaction mode before 0.20.0. Switching takes two steps. First, set `pool_mode` to `session` in `pgbouncer.ini` or in your provider's settings, including any override for your database or user. Second, reconnect the servers. If PgBouncer changes mode without a restart, some API requests fail, and sessions can stop answering for several minutes unless you restart the servers.